How quickly a runner exited is the signal a supervisor should use for lengthening the wait between restarts in a Claude Code self-hosted environment (public beta, Team and Enterprise plans), and the runner's output is where the reason is found. An unsupported flag combination, which fails every time, and an API that stayed unreachable through the runner's retries, which can recover on its own, look identical in one respect: both produce the same exit code. No code is reserved for errors that recur on each start.